An unchanged bucket after test requests means that a platform's Enterprise Frontier Safeguards (EFS) setup on Claude Platform hasn't been confirmed yet. The platform, which holds the bucket in this case, works through the checks that match its bucket type, either Amazon S3 or Cloud Storage. Success looks different: fresh objects are written to the bucket, and the prefixes where they appear are `slab/` or `safeguards-data/slab/`.